**Q: I deployed a remote MCP server to our Claude Desktop on 3P users, and it needs a login. Nobody has signed in yet and I can't spot it. Did the deployment fail?**

Not necessarily. A remote managed MCP server that has never connected, such as one still waiting for a sign-in, can show up on the **Plugins** page in Claude Desktop, in the **From your organization** section. Start there. When it isn't in that section, go to **Plugins > Your plugins > Show all** and look through the full list. To see whether the server is returning an error, click **Test this connection** in the in-app configuration window.